**Beginner question: the agent saved a note that's plain wrong. Does my app have to start a session and ask it to erase the file?**

No session is needed. Your host application can manage the memories in a Claude Managed Agents memory store directly, which suits review workflows and correcting bad memories. Deleting requires two identifiers: the memory's `mem_...` ID and the `memstore_...` ID of the store that holds it. In the Python SDK, with `mem` and `store` as those objects:

```python
client.beta.memory_stores.memories.delete(mem.id, memory_store_id=store.id)
```

The removal is recorded as a memory version with `operation` `"deleted"`. Memory stores are in public beta, and the SDK sets the required `agent-memory-2026-07-22` header on this call automatically.